**Finance wants a line item for "workflow runs" in our Claude Managed Agents forecast. What price per run do I put in?**

There's no per-run price to enter. A workflow run, meaning one execution of a program an agent writes to run many agents (dynamic workflows, beta), has no price of its own. What you pay for is the tokens its agents use, billed at each model's rates like the session's other tokens. Forecast from expected token use per model.

The run's model requests also count toward the session's budget, so a large run uses up the same budget as the rest of the session. Claude Managed Agents pricing lists all of a session's charges.